**Terraform, `anthropic_beta_agent`: let web_fetch use links from search results but not links from its own fetch results. How?**

Set `server_tool_results` under `web_fetch.url_sources`. In the Anthropic Terraform provider, this attribute determines which of the web_search and web_fetch tools' results contribute URLs that web_fetch may fetch. It can be "all" (the default), "none", or an `only` or `except` list, and each name in a list must be "web_search" or "web_fetch".

An `only` list containing "web_search" keeps search results as a URL source and drops web_fetch results. Inside `tools.agent_toolset_20260401.configs.web_fetch`:

```terraform
url_sources = {
  server_tool_results = {
    only = { tools = [{ name = "web_search" }] }
  }
}
```